A warehouse supervisor answers "yes" every time Lena's desktop agent asks permission, yet each action is refused. Lena's approval function returns the string that the supervisor typed.

In the Anthropic Python SDK's beta computer toolset (`computer_toolset_20260801`, a driver subclassed from `BetaAbstractComputerToolset20260801`), the callback passed as `confirm=confirm` is asked before each call runs, and only `True` approves. Any other answer refuses the call, a non-empty string included. An exception inside the callback refuses it as well. To choose the wording of a refusal, Lena can raise `ToolError`:

```py
from anthropic.tools import ToolError
from anthropic.tools.computer import BetaComputerConfirmContext

def confirm(context: BetaComputerConfirmContext) -> bool:
    if supervisor_answer(context) == "yes":  # her own prompt
        return True
    raise ToolError("The supervisor declined this action.")
```

The tool runner stops a turn's computer actions at the first refused one, while other tools in that turn still run.